Marcus, a sales analyst, shared a tool he built in Claude with his whole company last month. He has since improved it, and he asks whether the update skips the approval step because the first edition already passed.

It does not skip it. His tool is a plugin published to the organization's library, the place in Claude where everyone in the organization can find and use published skills and plugins. Anthropic's claude.com changelog states that new versions of a published skill or plugin go through the same setting that governs publishing. Owners choose that setting in admin settings on claude.ai, and it is Open, Requires review, or Off. Marcus's company uses Requires review, so his new version falls under Requires review as well, and his request goes to the one queue used under that setting.